A freelance journalist on a deadline wants published statistics for a story. He has set up data tools before and remembers the delay of registering for an account credential and pasting it into a settings file. His question is whether he must obtain such a credential before Claude can help him pull charts and figures.

For the Our World in Data plugin in the Claude marketplace, the answer is no. Its listing states it in three words: "No API key." An API key is the access credential that many data services ask for, and this plugin does not require one.

The journalist can go to claude.com/marketplace/plugins/our-world-in-data and use the "Add to Claude" link. The plugin's agent skills cover searching published charts, explorers and articles from Our World in Data, fetching the data and metadata behind them, embedding charts, and citing the original sources.